**Q: Is there a `download_progress` event in Claude's browser use tool? I want to push percent-complete updates.**

There isn't one. The browser use tool (`browser_toolset_20260801` in the Claude API) defines three download entry types. Your application places them in the `state_changes` array of a `browser_state` block, which is the content block that reports tab state and side effects inside a `tool_result`.

| `type` | Required fields | Optional fields |
| --- | --- | --- |
| `download_started` | `download_id`, `url` | none |
| `download_completed` | `download_id`, `url` | `path`, `size_bytes` |
| `download_failed` | `download_id`, `url` | `error` |

An entry carries only the fields that its `type` declares. A percentage field has no place on any of the three, `size_bytes` belongs only on a completion, and `error` belongs only on a failure.